**Allow owners to access this settings page from any IP address** is a checkbox in claude.ai that lets a Claude Enterprise owner fix the IP allowlist (beta) from anywhere. The Claude Console equivalent for Claude Platform reads **Allow admins to access this settings page from any IP address** and gives admins the same ability. Anthropic recommends selecting it as a way back in. It has a downside: an attacker who compromises an admin's or owner's session could update the allowlist from a remote location.